**Would signing a BAA make an organization that handles health data eligible for EFS?**

It wouldn't. On Claude Platform, accepting the terms for Enterprise Frontier Safeguards (EFS), a beta feature, gives access only to organizations that don't process protected health information (PHI). Having a Business Associate Agreement (BAA) with Anthropic leaves that rule unchanged: an organization that processes PHI doesn't get access this way, with a BAA or without one.

EFS is not a HIPAA-eligible service, and it falls outside what your BAA covers. Never send PHI to a workspace that uses EFS. A company with PHI workloads runs them in a different organization, one that doesn't get EFS.